**Code-level gates for deploys, refunds and payments**

A code-level gate is a check in your application that decides whether a risky tool call from Claude actually runs. On Claude Platform it is the main safeguard for agents that use async tools, which are tools whose results can reach the conversation much later than their calls. Any deploy, refund, payment or similar step that needs an approval or a check first should have that requirement enforced by the gate. How Claude reads a tool result must not be what keeps the step from happening.